**Generate memory from chats** is the Claude setting that also controls the monthly recap, the usage summary on the Reflect page. It is in **Settings > Your Claude**, or **Settings > Memory** in the older Settings layout. Turning it off disables the recap. The recap has no dedicated toggle, so whenever this memory setting is on, the recap is enabled too, and it is available by default for eligible accounts (Free, Pro, Max and Ultra plans, not Team or Enterprise).